Your account team can tell you whether your organization qualifies for zero data retention with a Covered Model on Claude in Microsoft Foundry. Without that qualification, such a model requires that data be retained for 30 days. Check this before deploying one particular Opus model, which also cannot be hosted on Azure and runs on Foundry solely on Anthropic infrastructure: Claude Opus 5.6, default deployment name `claude-opus-5-6`.